A request involving the live web can take many forms: a search, a page to read, data to extract, a form to fill, a site to automate, or work inside a logged-in app. TinyFish, a web toolkit plugin in the Claude marketplace, has several tools for such jobs, and one of its eight components exists to choose which tool fits. That component is tinyfish-web.